`--continue` and `--resume` in Claude Code were broadened in version 2.1.118 to find sessions that added the current directory via `/add-dir`. The `/model` picker changed in that release too. When a custom `ANTHROPIC_BASE_URL` gateway is in use, the picker now honors `ANTHROPIC_DEFAULT_*_MODEL_NAME` and `_DESCRIPTION` overrides.